An engineering manager sorts her team's recurring Claude jobs by label. One morning a nightly job no longer carries the label she expects, and she wants to see whether anyone changed it.

In Claude Code such a job is a routine, which the apps also call a scheduled task. The Compliance API activity feed records changes to a routine's tags as `ccr_routine_tags_updated`. The activity covers both directions: a value was set or changed for some tag keys, or removed for others.

```
GET /v1/compliance/activities?activity_types[]=ccr_routine_tags_updated
```

The field that identifies the routine is `scheduled_task_id`, with values like "trig_01HX...". She matches that ID against the nightly job and reads `actor` on the matching activity. A page can hold fewer than `limit` activities while `has_more` is `true`, so she keeps paging until `has_more` is `false`.